Writing `./../plugins/my-first-plugin` as a plugin's relative `source` in a Claude Code `marketplace.json` file makes the entry invalid. The path is written from the marketplace root and doesn't begin inside `.claude-plugin/`, so `..` isn't needed to leave that folder. This mistake can be caught before any install, as can a plugin name or marketplace name that violates the naming rules. The command that flags them is `claude plugin validate`, and its message for this path begins `Path contains "..": ./../plugins/my-first-plugin`.